`max_tokens` covers thinking and text as one combined amount, and the Claude API enforces it as a hard limit on each request. That makes it a way to cap per-request spend. If the value is too low, the answer gets cut off. In a tool loop, where an agent sends a series of requests, every request carries its own `max_tokens`.